**Q: I run a revenue cycle team and denials are eating our week. Can Claude tell us whether a code is billable before the claim goes out?**

It can with the ICD-10 connector. The connector's `validate_code` tool checks whether a code exists in the 2026 ICD-10 database and whether it is valid for HIPAA-covered transactions. It also distinguishes billable codes from category headers, which are shorter grouping codes such as "E11" that are not valid for billing. Revenue cycle teams can validate codes before claim submission to reduce denials. Typical prompts include "Is E11.9 valid for HIPAA transactions?" for a diagnosis and "Validate this procedure code 0DTJ4ZZ - is it valid for inpatient hospital billing?" for a procedure.